The Claude Desktop signing key on Linux can be checked before it is trusted. This verification is optional and uses `gpg` to display the key file saved during apt setup:

```bash
gpg --show-keys /usr/share/keyrings/claude-desktop-archive-keyring.asc
```

The fingerprint in the output should match this value:

```
31DD DE24 DDFA B679 F42D 7BD2 BAA9 29FF 1A7E CACE
```

Claude Desktop for Linux is in beta and supports Ubuntu and Debian.